# Who Should Perform This Step? A Sorting Guide for Claude API Agents

Before tuning an agent on the Claude API, list its steps and assign each to the quickest suitable performer. Every model call pays its own wait for a first token.

| Nature of the step | Performer |
|---|---|
| Reformatting, keyed lookup, arithmetic | Application code |
| Many tool calls, no reasoning between them | One script written by Claude |
| Several independent tools needed now | Concurrent tool execution |
| Independent subtasks that need a model | Subagents |

**Application code.** When the application can convert a format, fetch a value by key or do a sum itself, a model call only adds delay.

**A script.** With programmatic tool calling, Claude writes a single script that issues the whole run of tool calls, and sampling resumes only after the script completes. Because a fixed overhead applies, a handful of small calls gains little. The same goes for a chain in which each call depends on reading the result before it.

**Concurrent execution.** In parallel tool use, one response from Claude requests multiple independent tools. The saving exists only if the application runs them at the same time. A sequential loop forfeits it, and so does code that disables parallel calls. Tools with side effects or a required order may have to remain sequential.

**Subagents.** A subagent is a separate request that has its own context and returns only its finding. When independent subtasks run this way concurrently, the task waits for the slowest one rather than for all of them added together. Subagents can add cost, so measure dollars alongside seconds.